**`client.beta.messages` and tool change blocks**

`client.beta.messages` is the namespace on which the Claude SDKs type the `tool_addition` and `tool_removal` blocks. These blocks belong to mid-conversation tool changes, a beta feature of the Claude API that adds and removes tools between turns while the cached prefix survives. A Python request pairs the namespace with a beta flag:

```python
client.beta.messages.create(
    model="claude-opus-5-6", max_tokens=1024,
    betas=["inline-tools-2026-09-15"],
    tools=tools,
    messages=messages + [{"role": "system", "content": [
        {"type": "tool_removal",
         "tool": {"type": "tool_reference", "name": "get_weather"}},
    ]}],
)
```